**When a project outgrows its seats**

Dr. Nasser's structural biology lab has an ambitious plan to analyze thousands of protein families with Claude. His heaviest users already have the higher seat tier, and his estimate shows that the project needs far more capacity than that.

The lab uses the Claude Team plan for scientists, the discounted Team subscription for verified academic and non-profit research groups, where Premium seats add five times more usage. For work beyond what a seat provides, Anthropic runs AI for Science, its grant program for ambitious research projects that need more capacity.

AI for Science is application-based and reviewed on merit, so Nasser has to apply and make the case for his project. Details on the program and on how to apply are at anthropic.com/news/ai-for-science-program.